**`inputs`, `outputs` and `output_behavior` in `BetaDream`**

`inputs` and `outputs` are arrays in the example `BetaDream` response of the Claude Dreams API (research preview), and each entry shown has a `type` of `memory_store` and a `memory_store_id`. `output_behavior` appears there as an object whose `type` is `create_new`. A `BetaDream` describes a dream, an asynchronous job that reorganizes a memory store. An excerpt of the example response:

```json
{
  "inputs": [
    {"memory_store_id": "x", "type": "memory_store"}
  ],
  "output_behavior": {"type": "create_new"},
  "outputs": [
    {"memory_store_id": "memory_store_id", "type": "memory_store"}
  ]
}
```